`memory_sync_interval=None` on a Python `EnvironmentWorker` switches off memory support for self-hosted Claude Managed Agents sandboxes (beta). The equivalents are `memorySyncIntervalMs: null` in TypeScript and `MemorySyncInterval` set to `-1` in Go. Such a worker neither downloads nor syncs memory stores. If a session with attached stores lands on it, the session runs without them while its system prompt continues to describe them. Use the setting only where sessions attach no stores.